To watch a support agent work through tickets in Anthropic's agent-sdk-workshop repository, and to see how its system prompt changes the outcome, a participant needs one command and one file. The prompt the agent begins with lives in `config.py` under the name `SYSTEM_PROMPT`, and swapping it for a vaguer prompt shows how the results degrade. Launching the exercise, called the customer-support breakout, takes this command:

```
./workshop breakout customer-support
```